`claude plugin restore-set-aside` (Claude Code v2.1.321 or later) restores options and secrets set aside when your organization replaced a marketplace with a same-named one. Once restored, they are readable by any plugin installed under that `name@marketplace` id, including one from the replacement marketplace. If you don't want that, leave them set aside or pass `--discard` to delete them. Where the id already holds a value for an option, restoring can keep the existing value and drop the set-aside one.